**I rolled out the offline build of Claude Desktop on 3P, and I assume there's a config key that tells it to use the bundled SSH components instead of downloading them. Which one do I turn on?**

There isn't one to turn on. Claude Desktop on third-party (3P), when installed from the offline installer, uses its packaged copies of the remote server and the Claude Code engine for SSH remote sessions to Linux hosts without any setting. Those are the two programs that Claude Desktop places on a host, and the app uploads them over the SSH connection. The automatic use of bundled copies applies to Linux hosts, since the offline installer includes neither program for macOS or Windows hosts.